**Code review: updating an environment variable vault credential**

A teammate proposed this body for the Claude API's beta Update a Credential endpoint. The target is an environment variable credential stored in a vault, and the goals are to rotate its secret, rename the secret, and remove a metadata key called `owner`.

```json
{
  "auth": {
    "type": "environment_variable",
    "secret_name": "PAYMENTS_KEY_V2",
    "secret_value": "new-secret-value",
    "injection_location": { "header": true, "body": false }
  },
  "metadata": { "environment": "production" }
}
```

**Remove `secret_name`.** It is immutable on an environment variable credential. An update can change `secret_value`, `injection_location` and `networking`, so the rename isn't possible here.

**`secret_value` is fine.** It replaces the stored secret and must be 1 to 4096 characters with no control characters. If the script reads the value from a file, strip any trailing newline, since a newline is a control character.

**`injection_location` is valid.** Its two optional booleans say where the secret is substituted for its placeholder: `header` covers a placeholder in a request header value, and `body` covers one in the request body.

**`owner` will survive.** `metadata` is a patch. A string value upserts a key, null deletes it, and omitted keys are preserved. Deleting `owner` takes an explicit null.

**A caution for later.** `networking` behaves differently from `metadata`: a new networking scope replaces the stored one as a whole, so any future change must send the entire scope.

The revised body:

```json
{
  "auth": {
    "type": "environment_variable",
    "secret_value": "new-secret-value",
    "injection_location": { "header": true, "body": false }
  },
  "metadata": { "environment": "production", "owner": null }
}
```